After her university lab put Claude Code behind a central proxy, Ines assumed the proxy now picked the model for her, and she couldn't tell how to switch. The lab's administrator, meanwhile, wants students limited to a shorter list of models than staff.

A gateway, the proxy between Claude Code and the model provider, routes model API requests. Choosing which model answers is configured separately. Ines selects it herself, either with the `/model` command in Claude Code or with model environment variables.

The administrator can still set boundaries if the lab uses Claude apps gateway, Anthropic's self-hosted gateway included in the `claude` binary. It can bound the choice with an `availableModels` allowlist defined per group, so students and staff each pick from their own permitted set.